`web_search_tool_result_error` is the object that reports a failure of the Claude API's web search tool, such as hitting a rate limit. The HTTP status of the response is still 200. The error sits in the body, inside a `web_search_tool_result` block whose `content` is this single object in place of the usual list of results. Its `error_code` names the cause.

```json
{
  "type": "web_search_tool_result",
  "tool_use_id": "srvtoolu_a93jad",
  "content": {
    "type": "web_search_tool_result_error",
    "error_code": "max_uses_exceeded"
  }
}
```